For a genealogy research assistant written in Rust, the developer wants to experiment with a Claude API feature that is still in beta. They have begun assembling raw HTTP requests by hand, assuming that typed calls cover only finished features.

The Anthropic Rust SDK, which is itself in beta, has a typed route. Three things change from an ordinary call: the types come from `anthropic::types::beta`, the params builder names the beta with `add_beta()`, and the request goes through `client.beta()`.

```rust
let question = BetaMessageParam::user("Summarize these parish records");
let params = MessageCreateParams::builder()
    .model(Model::ClaudeOpus5_6)
    .max_tokens(1024)
    .messages([question])
    .add_beta(AnthropicBeta::ContextManagement2025_06_27)
    .build();
let message = client.beta().messages().create(params).await?;
```

`BetaMessageParam` takes the place of `MessageParam` here, and `AnthropicBeta::ContextManagement2025_06_27` is one example of a beta name.